Before his team adds any new plugin to Claude, an IT administrator at a logistics firm likes to know whether anyone has confirmed who built it. A colleague has asked for the Tableau plugin, so he opens its page in the Claude marketplace to look for some sign of that check.

He finds it in the developer tier, a label on the listing. The Tableau plugin carries the tier "Verified." The marketplace explains the label this way: "Verified plugins come from developers whose identity Anthropic has verified." The check therefore concerns the identity of the developer, which in this case is Tableau, since the listing also reads "Made by Tableau." A "Learn more" link sits beside the explanation. The administrator can report that Anthropic has verified the identity of the developer behind the Tableau plugin.